**Which duplicate skill wins, and where it lands**

Two admin-provisioned skill entries that share a name do not become two skills in the Claude add-ins for Excel, PowerPoint, Word and Outlook. The entry written last is used, while the earliest occurrence fixes its position in the list. An admin who appends an updated entry under an existing name therefore replaces the skill without moving it. Claude for M365, deployed through Amazon Bedrock, Google Cloud Vertex AI, Microsoft Foundry or an LLM gateway, applies this repeated-name rule to the `skills` array in each bootstrap endpoint response.